**Someone called the context window "a public good" in my Skill review. Meaning what?** *They flagged my long `SKILL.md`, though I thought lazy loading made length irrelevant.*

The phrase means that your Agent Skill doesn't own the context window, the space that holds what Claude works from. That space is shared with the system prompt, the conversation history, the metadata of other Skills and the actual request.

You're right that Claude reads `SKILL.md` only when the Skill becomes relevant. On-demand loading delays the cost but does not remove it. From the moment Claude loads the file, each token in it competes with the conversation history and the rest of that shared context. Your reviewer's point stands: keep `SKILL.md` concise even though it isn't loaded at startup.